**Q: I keep seeing Richpanel called "AI-native." I assumed that means the AI just drafts replies and my agents still handle every ticket. Am I right?**

No, Richpanel describes a different division of work. In its Claude marketplace listing, Richpanel calls itself "the AI-native helpdesk" and says its AI agents resolve customer conversations end to end. The human team handles the exceptions, and it does so in the same inbox where the AI agents work. By Richpanel's account, then, people step in for the exceptional cases rather than for every conversation. The company says the product is built for support teams that outgrew their helpdesk.